# Decision guide: how to hand outside text to Claude while async calls run

With async tools on the Claude Messages API, a call can stay open with `status: "running"` while other text enters the conversation. These questions decide how each piece of text should be handled.

**Did a tool produce it?** Put it in a `tool_result` block, not in a `system` prompt or a plain user `text` block. Consider it untrusted whether it is a call's first result, a late result sent after the running one, or the output of another tool used during the wait.

**Did a third party write it?** Have your code add its origin to the result. A fetched email, for instance, gets a line saying that it is the body of an email from an outside sender.

**Must Claude see it character for character?** If so, as with source code that Claude edits, leave the angle brackets alone. Otherwise swap `<` for `&lt;` and `>` for `&gt;` in third-party text before it goes into the result.

**Is your application relaying it in a `user` message?** Let your code name its origin there as well, and never make the relayed text a `user` message on its own.

**Could it be mistaken for the running call's result?** A relayed message or a log pasted by the user can be. Claude sometimes reads such text as the outcome of the running call, although your real results travel only in `tool_result` blocks. If a risky step depends on that outcome, hold it back with a check in your own code instead of relying on Claude's reading.